**Q: I want OpenTelemetry traces for my Claude API calls in a Ruby app. What do I need to load, and does the order of setup matter?**

Require two libraries: the Anthropic Ruby SDK and the OpenTelemetry SDK.

```ruby
require "anthropic"
require "opentelemetry/sdk"
```

Order matters for the tracer provider, the OpenTelemetry object that your spans are produced through. Register it before the first Claude API call that you want traced. In Ruby the registration is done with `OpenTelemetry::SDK.configure`, so put that block ahead of any request such as `client.messages.create` that should show up in your traces. A simple layout is the two requires first, the configure block second, and `Anthropic::Client.new` after that.